**Turning off `spinnerTipsEnabled` from a Claude Code mod**

To flip one setting while keeping all the rest, copy the existing settings and override that key; the place to do so is a `settings.read` hook. The early return below hands back reads of one source, so only merged settings change, and hands back a later hook's `{ deny }`. It covers reads by mods and, from v2.1.304, by Claude Code. On managed machines and Team or Enterprise logins, the built-in guard may skip it for mods you install or load with `--plugin-dir`.

```javascript
on('settings.read', async ($, e, next) => {
  const read = await next(e)
  if (e.source || !read.value) return read
  return { value: { ...read.value, spinnerTipsEnabled: false } }
})
```